A sports stats dashboard parses the first piece of text in each reply as JSON and loads the values into columns by position. After moving to Claude Sonnet 5.6 with structured outputs, it occasionally hits half-finished JSON or puts assists in the goals column.

Three reading habits apply to structured outputs and strict tool use on Claude Sonnet 5.6. The stop reason comes first: a JSON output should be used only at `end_turn`, and tool calls should run only at `tool_use`. Next, the JSON should come from the last `text` block in the response, because an earlier block can hold unfinished JSON. Finally, values should be read by key, since fields might not follow the order in the schema.

For the dashboard, that means checking for `end_turn`, selecting the final block of type `text`, and mapping `goals` and `assists` by name.